**Is there an `anthropic-priority-requests-remaining` header on the Claude API?** *I figured the Priority Tier headers mirror the regular rate limit ones.*

Only partly. Six headers are Priority Tier only, and all of them concern tokens, split into input and output:

```
anthropic-priority-input-tokens-limit
anthropic-priority-input-tokens-remaining
anthropic-priority-input-tokens-reset
anthropic-priority-output-tokens-limit
anthropic-priority-output-tokens-remaining
anthropic-priority-output-tokens-reset
```

The suffixes behave as they do in the `anthropic-ratelimit-*` family. A `-limit` value is the maximum number of Priority Tier input or output tokens allowed within any rate limit period. A `-remaining` value is the number of those tokens left before rate limiting, rounded to the nearest thousand. A `-reset` value is an RFC 3339 time for when that Priority Tier limit is fully replenished.